**Giving one person the right to call Claude in a Google Cloud project**

Suppose the account you@example.com needs to call Claude through the Google managed service. The account is written as the member `user:you@example.com` and bound to the Agent Platform User role in the project, with the real project ID in place of `PROJECT_ID`:

```bash
gcloud projects add-iam-policy-binding PROJECT_ID --member=user:you@example.com --role=roles/aiplatform.user
```

Running this changes the project's Identity and Access Management (IAM) policy, so a person without that right needs an admin to run `gcloud projects add-iam-policy-binding` on their behalf.